The measuring budget in a latency search on a Claude API workload sometimes can't hold every combination of changes on every configuration (a model, effort and thinking choice). Changes are then cut first. Those with the largest measured effects survive, as does any change that moved the second wait, a latency measure other than the chosen one. Configurations are cut only afterward, keeping the best one for each of the two results: the best at no more than today's cost and the best within the cost limit.